**I have a handful of workspace IDs saved in our tooling. Can I fetch just those in one call? I tried once and got fewer back than I asked for, which confused me.**

Yes, the `ids[]` query parameter of the Claude API's List Workspaces endpoint (`GET /v1/organizations/workspaces`, beta organization API) narrows the results to the Workspaces whose IDs you supply, up to 100 of them.

A short result has a few documented causes. `include_archived` and `include_default` remain in force alongside `ids[]`, and both default to `false`, so an archived Workspace or the organization's default Workspace won't appear until you set the matching flag to `true`. IDs belonging to Workspaces that the caller can't list are dropped from the results too.